An engineer at a logistics firm maintains a Model Context Protocol (MCP) server that reports its progress by sending log lines to the client inside the protocol itself. He is updating the server for MCP protocol version `2026-07-28` and wonders whether that habit should carry over.

His method, logging over the protocol with `notifications/message`, is deprecated as of protocol version `2026-07-28`. Two routes for server logging remain. A server on the stdio transport can write structured logs to stderr, the standard error stream. A server on any transport can send its logs through OpenTelemetry. Since his firm runs one copy locally over stdio and another over Streamable HTTP, he can use stderr for the local copy, while OpenTelemetry covers both.